**Q: When a build goes red, what can an agent connected to TestDino actually dig up for me?**

The TestDino MCP server, the remote service that links AI coding agents to TestDino test data, covers three areas that apply here. For connection and access, it validates access and discovers organizations and projects. For test run analysis, it lists runs and reviews failures by branch, commit, author, environment and time range. For test case debugging, it inspects a case's details, historical failures, retries and artifacts. Two of TestDino's own example prompts show the move from a run to a single test:

```text
List failed test cases from the latest run
Debug the failing test case "visual.spec.js" in TestDino
```